**Q: When should a programmatic tool calling loop keep going, and when should it stop?**

Programmatic tool calling on the Claude API has the model call your tools from a script in a code execution container. The Python loop in the November 2026 Claude latency cookbook handled each response `m` like this:

```python
history.append({"role": "assistant", "content": m.content})
results = [
    {"type": "tool_result", "tool_use_id": b.id, "content": list_paid_claims(**b.input)}
    for b in m.content
    if b.type == "tool_use"
]
if results:
    history.append({"role": "user", "content": results})
elif m.stop_reason != "pause_turn":
    break
```

Every assistant reply joined `history`, the messages list. Replies with `tool_use` blocks were answered through `list_paid_claims`, the demo's tool function. With no tool calls, a `stop_reason` of `"pause_turn"` meant sending another request, and anything else ended the loop. It also passed `m.container.id` forward as `container` and capped itself at 40 requests.